**`chunk_by_sentence` in Python**

`chunk_by_sentence` is a Python function for sentence-based chunking, a good middle ground among strategies for dividing documents in a RAG (Retrieval Augmented Generation) pipeline with Claude on Google Cloud's Vertex AI. It splits text at whitespace following `.`, `!` or `?`, joins each group of sentences with spaces, and advances `start_idx` by `max_sentences_per_chunk - overlap_sentences`. The defaults are 5 and 1.

```python
import re

def chunk_by_sentence(text, max_sentences_per_chunk=5, overlap_sentences=1):
    sentences = re.split(r'(?<=[.!?])\s+', text)
    chunks = []
    start_idx = 0
    while start_idx < len(sentences):
        end_idx = min(start_idx + max_sentences_per_chunk, len(sentences))
        current_chunk = sentences[start_idx:end_idx]
        chunks.append(' '.join(current_chunk))
        start_idx += max_sentences_per_chunk - overlap_sentences
        if start_idx < 0:
            start_idx = 0
    return chunks
```